After reading a business summary in chat, a yoga studio owner wants something she can glance at on screen, not a text file. The business-pulse skill in Anthropic's small-business plugin delivers a full pulse page alongside the chat pulse, never instead of it. Claude picks the format by checking the `Output preference` stored in the owner's `## Business context` block, following the shared style guide rule in `../../shared/artifact-style.md`, and it never defaults to a markdown file. The default is a visual artifact, meaning the pulse rendered as an HTML page in the house style. If her preference is set to "best for skill," she also gets the visual artifact, because, in the skill's words, "a pulse is scanned, not filed."